**The `actor_types[]` filter in Get Cost By Dimension**

`actor_types[]` limits the Claude API's beta endpoint `GET /v1/organizations/analytics/cost` to usage attributed to particular kinds of identity. Its four values are `api_actor`, `federated_actor`, `service_account_actor` and `user_actor`. Federated identities have no tagged ID, which means the ID-based `actor_ids[]` filter cannot select them, and `actor_types[]` has to be used instead.

```
GET /v1/organizations/analytics/cost?starting_at=2026-03-01T00:00:00Z&actor_types[]=federated_actor
```